# Briefing for a team assigned to review Safety Cases

Your organization is adopting Enterprise Frontier Safeguards (EFS), and that decision creates the job you have been given. This briefing explains why.

EFS, currently in beta, gives eligible organizations Zero Data Retention (ZDR) on Claude's most capable models, with Claude Fable 5.2 as one example. Anthropic holds on to none of the prompts and responses. Sealed Safety Data is written instead to storage that your organization owns.

Traffic is still checked. Anthropic runs automated safety monitoring on it, and the cases that the monitoring flags are called Safety Cases. Under EFS, Anthropic Human Review is always off, so those cases come to people at your organization and not to reviewers at Anthropic.

Two comparisons put the role in context. On the default arrangement, Anthropic managed, the reviewer can be either a small, specialized team at Anthropic or the customer's team, and Enterprise Data Controls covers that choice. EFS offers no such choice. On Legacy ZDR there is no automated safety monitoring, but model and capability access is limited. An organization picks EFS when it wants the most capable models and needs its Sealed Safety Data kept in its own cloud account.

One expectation should be set early: the bucket is not an archive for you to browse. It receives prompts, responses and model reasoning encrypted in Anthropic's format, and your team cannot read that Sealed Safety Data, regardless of who owns the bucket.